# Design note: admitting and rejecting traffic at an MCP endpoint

This note covers how a Model Context Protocol (MCP) server on the Streamable HTTP transport, revision 2026-07-28, decides whether to let traffic in and which status it returns. The MCP endpoint is the server's single HTTP path that supports POST.

## Protections

The threat is DNS rebinding, which attackers could use to interact with a local MCP server from remote websites. Three measures address it, at two levels of obligation. Checking the `Origin` header on every incoming connection is required. Binding to `127.0.0.1` instead of `0.0.0.0` is recommended when the server runs locally, because the latter covers all network interfaces. Proper authentication is recommended for all connections.

## Status codes

| Situation | Required reply | Body |
|---|---|---|
| `Origin` present and invalid | HTTP 403 Forbidden | May be a JSON-RPC error response with no `id` |
| Notification accepted | `202 Accepted` | None |
| Notification cannot be accepted | An HTTP error status, such as `400 Bad Request` | May be a JSON-RPC error response with no `id` |

The 403 rule is stated for a header that is both present and invalid. The `400 Bad Request` code is an example, and the requirement is that some HTTP error status is returned.

## Scope of the notification rows

The two notification rows describe transport mechanics for a POST whose body is a JSON-RPC notification. The core protocol in this revision defines no client-to-server notifications over Streamable HTTP. Its one client-sent notification, `notifications/cancelled`, is used only on stdio.